An engineer at a recruiting software company wants a script that saves the current roster of companies that can qualify for zero data retention (ZDR), so he can compare it with the employers his product serves.

On the Claude API, Anthropic's ZDR eligibility list takes two requests. The first finds the newest version for the `efs_edc_20261119` policy, and the second downloads that version's CSV file by its `id`. Both need the `platform-efs-attestation-2026-11-05` beta, which the SDK and the CLI send automatically. With the Python SDK:

```python
client = anthropic.Anthropic()

page = client.beta.user_profiles.eligibility_lists.list(
    policy="efs_edc_20261119",
    limit=1,
)

for version in page.data:
    file = client.beta.user_profiles.eligibility_lists.download(version.id)
    file.write_to_file("eligibility_list.csv")
```

With `limit=1`, the response holds only the newest version. The list is available only after his company accepts the Platform Zero Data Retention terms.